So that a user can check how a contract question was interpreted before any reading begins, one skill in the Claude for Healthcare plugin builds a research brief from the question and presents a plan covering its reading of the question and the material it intends to read. Nothing proceeds until the user approves, and no further pause follows. After silent reading, the chat receives judgment calls and then an answer in which each claim is backed by a quote. This plan-then-confirm flow belongs to Anthropic's Contract Reasoning skill.